**Q: Where's the token for my MCP tunnel hiding? I skipped programmatic access, and I was going to drop it in our team chat once I find it.**

Open the tunnel's detail page in the Claude Console and click the eye icon next to **Token** to reveal it. Keep it out of chat: the tunnel token is a secret, and it goes to your tunnel stack as one. A deployment without programmatic access needs one more item from you, a CA certificate that you generate and register on the tunnel. Both come on top of the tunnel ID (`tnl_...`) and tunnel domain that every deployment uses. MCP tunnels on Claude Platform are in research preview.